How much data does a custom adapter have to supply before Claude Platform's hillclimb eval tooling can draw a report? Very little: three fields are enough, and parts of `report.html` with no data behind them stay hidden. Richer runs lose nothing, because CIs (confidence intervals), attachments, judge explanations, splits and reps all appear once the adapter includes them. This follows from the rule for `state.json`, the adapter's output, in which anything not marked required may be omitted. The minimal set is `metrics`, `variants` and `examples`.